A Safety Case in Enterprise Frontier Safeguards (EFS) is raised when automated review finds possible misuse, and it lists the flagged transcripts. For platforms that serve Claude to end customers on Amazon Bedrock, Safety Cases come only as files. Each Case file appears in the EFS storage bucket under `review-cases/`, where whoever holds the bucket reads the transcripts and investigates.